**The user's authority in the doc-coauthoring workflow**

Anthropic's doc-coauthoring skill, found in the anthropics/skills GitHub repository, casts Claude as an active guide through a three-stage writing workflow, yet it leaves control of both the process and the result with the user.

Control over the process appears in the rules for deviations. The skill says always to give the user agency to adjust it. Someone who wants to skip a stage is asked whether they want to skip it and write freeform, and someone who seems frustrated hears an acknowledgment that things are taking longer than expected, along with suggested ways to move faster. Claude is not meant to "sell" the approach. Its tone should be direct and procedural, with rationale explained briefly when it affects user behavior. The skill still puts quality over speed: no rushing through stages, meaningful improvements in each iteration, and proactive questions about missing context so that gaps do not accumulate.

Responsibility for the result appears in the Final Review, which follows a pass in Reader Testing, the stage where a fresh Claude instance answers questions about the draft. Claude recommends that the user read the document through one last time, since they own it and are responsible for its quality. It suggests double-checking facts, links and technical details, and asks the user to verify that the document achieves the impact they wanted. The user then decides between one more review and calling the work done.

On completion, the skill has Claude offer three tips. The user can consider linking the co-authoring conversation in an appendix so readers can see how the doc was developed. Appendices can provide depth without bloating the main doc. The doc should be updated as feedback is received from real readers.